**`claude/channel/permission` and sender authentication**

The `claude/channel/permission` capability opts a Claude Code channel in to permission relay, so tool approval prompts are forwarded to it. A channel is an MCP server that pushes outside events into a session. Once the capability is declared, anyone able to reply through the channel can approve or deny tool use in that session. For this reason, a channel should declare it only if it authenticates the sender of each inbound message. Channels are a research preview feature that Team and Enterprise organizations must explicitly enable.